Claude Fable 5.1 (`claude-fable-5-1` on the Claude API) has a context window of 1M tokens and a maximum output of 128K tokens. The output figure is the limit on the synchronous Messages API. As input, the model takes both text and images. What it returns is text, so an image can be part of a prompt to Claude Fable 5.1 while the answer comes back in written form.